The Android Meeting SDK environment variables reference in the Zoom plugin, a partner-built Claude plugin in Anthropic's knowledge-work-plugins repository, closes with two notes on handling credentials. The first reads "Generate signatures server-side only." The second reads "Keep mobile client as consumer of short-lived tokens, not secret holder." Its variable table matches these notes by describing `ZOOM_SDK_SECRET` as a server-side signing secret.